# Worked example: a postdoc reaches the risk checkpoint

Consider a hypothetical postdoc preparing a fellowship application with the scientific-problem-selection skill from the Bio-Research plugin in Anthropic's knowledge-work-plugins repository.

**Choosing the route.** Skill 9, the complete workflow, is recommended for grant or fellowship applications that require systematic planning, as it is for new projects, major pivots, thesis committee preparation and startup planning. Had she needed only a risk assessment, an update to one component of a plan or a quick consultation, an individual skill would have been the recommended choice. She takes the full workflow.

**Preparation (Phase 1).** She records her background (field, position, lab expertise and resources, timeline constraints), her starting point (she must build on existing work) and her goal (a funding application).

**Risk analysis (Phase 3, Skill 2, about 3-5 days).** With an idea selected in the ideation phase, she proceeds as follows:

1. She extracts all of the idea's assumptions and labels each biological or technical.
2. Each assumption receives a risk score from 1 to 5 and a time to test.
3. She identifies the high-risk late-reading assumptions.
4. She designs go/no-go experiments and develops mitigation strategies.

Her literature search for this phase, Literature Integration Point 2, checks whether her method has worked before, what is known about her biological system, which success rates and effect sizes can serve as benchmarks, and whether her timeline is realistic.

She finishes with a 2-page Risk Assessment Matrix, a complete assumption analysis table, her top 3 high-risk assumptions with mitigation plans, the go/no-go designs and a revised timeline with decision points.

**Checkpoint.** The question is whether the risk profile is acceptable. Suppose her risk-5 assumptions are three years out. That exceeds the 2-year threshold, so Skill 9 directs her back to Skill 1 to reframe.